WIF, short for Workload Identity Federation, gives short-lived tokens for the Claude API to code that runs in CI, on a server, or in a cluster. It depends on an identity provider, meaning a service that issues the workload a signed token stating what the workload is. Many platforms label these OIDC tokens. GitHub Actions, AWS, Google Cloud, and Kubernetes all issue them. The method is for organizations in the Claude Console, and code that uses it has no key to create, copy, or rotate.